**Q: My `/model` menu in Claude Code shows "Org default". I'm guessing an admin at my company set that and it's there because I never chose a model myself?**

That's right. Claude Code 2.1.196 added support for organization default models. An admin sets the model in the org console, and it shows in `/model` as "Org default" when you haven't picked a model yourself. You may see the label "Role default" instead, which is the other wording the same feature uses. In both cases the condition is the same: the label appears when you have made no selection of your own.